A `request-id` header accompanies successful responses from Claude Models on Google Cloud (Anthropic managed), the Claude API that Anthropic runs and that you reach through your Google Cloud project. The header carries the request ID. Code that wants this value after a successful call reads it from the response headers under that exact name, in lowercase with a hyphen.